The package name `anthropic-ai/sdk` identifies the Anthropic PHP SDK in Composer, PHP's dependency manager. Installing it gives a PHP application access to the Claude API, provided the application runs on PHP 8.1.0 or higher. The install command adds a second package alongside it, Guzzle 7 (`guzzlehttp/guzzle:^7`), which is the recommended HTTP client because the SDK configures it for streaming with no additional setup.

```bash
composer require "anthropic-ai/sdk" "guzzlehttp/guzzle:^7"
```